**I'm new to Claude Managed Agents. I can see that a tool call was allowed or denied, but how do I find out which rule decided that?**

Look at the `evaluation` object, which most tool-use events (`agent.tool_use`, `agent.mcp_tool_use`, `agent.custom_tool_use`) carry beside the top-level `evaluated_permission` outcome. Its `type` names the permission policy that produced the outcome: `always_allow`, `always_ask` or `auto`. Under `auto`, where the server evaluates each call, the object also holds the server's determination in a nested `evaluated_permission` object. That nested object includes a `reason_code` when the outcome is `ask` or `deny`. An `evaluation` value for a denial under `auto` looks like this:

```json
{
  "type": "auto",
  "evaluated_permission": { "type": "deny", "reason_code": "high_risk" }
}
```

Since not every event has `evaluation`, check that it is present before reading it.